A developer who just joined a travel marketplace clones Anthropic's commerce agent blueprint and wants a map before reading further. Her question is how the customer-facing assistant's abilities are divided up in the code.

In the blueprint's repository, the shopping agent's capabilities are provided as skills and tools in six areas:

- catalog search
- multi-item planning
- deep research
- personalization
- customer care
- in-conversation UI

Most of these line up with abilities Anthropic lists for the agent: searching the catalog, assembling several items for one request, remembering a customer's preferences, answering questions about orders, returns and refunds, and showing products, comparisons and the cart inside the conversation. Her first task is improving how trip options are displayed in chat, so she starts with in-conversation UI.